**Q: Zoom Windows Meeting SDK: is `IMeetingSmartSummaryController` deprecated?**

Yes. The singleton hierarchy guide in the partner-built Zoom plugin, found in Anthropic's knowledge-work-plugins repository, lists `IMeetingSmartSummaryController` as deprecated and names `IMeetingAICompanionController` as the controller to use in its place.

A controller in this SDK is an object that groups the features of one domain, and you navigate to it from a root service instead of constructing it. The guide's path for AI Companion starts at the meeting service:

```
IMeetingService → GetMeetingAICompanionController()
```

Smart Summary and AI Query helpers are both reached from that AI Companion controller. Code that still refers to `IMeetingSmartSummaryController` should move to `IMeetingAICompanionController`.